A small caching ceiling is the correct estimate for some Claude API workloads. The ceiling measures how much prompt caching could still save, and it shrinks in two cases. In the first, input is mostly unique per-request payload, which can never be cached. In the second, the workload is already well cached, so little stable input remains to be repriced at the cache-read rate. A cost review reports the low number honestly and ranks caching accordingly.